`client.messages.batches.results(batch_id)` retrieves the results of a Message Batch in the Anthropic Python SDK. It is meant for use once the batch has been processed, which `.processing_status == 'ended'` indicates. The return value is iterated entry by entry; when `entry.result.type` is `"succeeded"`, the reply is in `entry.result.message.content`.

```python
import anthropic

client = anthropic.Anthropic()
batch_id = "batch_abc123"
result_stream = client.messages.batches.results(batch_id)
for entry in result_stream:
    if entry.result.type == "succeeded":
        print(entry.result.message.content)
```